**Filtering project usage down to Claude Code projects**

*I assumed that since project rows have a `product` field, I could send `filter[]=product:claude_code` to see only those projects. Is that the right syntax?*

No syntax works for that, because `product` is not a `filter[]` or `group_by[]` dimension on the Claude API's Get Project Usage endpoint (`GET /v1/organizations/analytics/projects`). It appears only as a returned field. The supported filter dimensions are `project_id`, `rbac_group_id` and `user_id`, and the supported grouping dimensions are `rbac_group_id` and `user_id`. An unsupported dimension returns 400. To isolate Claude Code projects, fetch the rows and keep those whose `product` equals `claude_code` in your own code, remembering that the field is omitted when the product is not known. The endpoint needs a Claude Enterprise plan and a `read:analytics` key.